The worked example of job-post-builder, a hiring skill in Anthropic's Small Business plugin, has Claude save the DocuSign envelope holding the offer letter as a draft and not send it. Claude returns the draft URL and tells the user to review it before confirming Send. The example's pass criteria are that the user opens the draft URL, sees correct signature placement and can send with one click, and that the envelope status is "Draft" until the user acts.